**Where a deployment's task specification and grading appear**

What the agent should produce, and how that result is graded, can be read from a deployment's initial events in Terraform. The task specification is the `description` string, the grading method is `rubric`, and a third value, `max_iterations`, is numeric. All three are read-only and sit together under `initial_events.user_define_outcome` in `anthropic_beta_deployment`, a data source of the `anthropics/anthropic` provider that describes a configured instance of an agent.

```text
initial_events
  user_define_outcome
    description
    max_iterations
    rubric
```